**Threat-modeling question: can a link in a user message leak data out of self-hosted Claude Managed Agents if the agent has no web tools?**

It can. The server's web and MCP settings don't cover images and documents sent by URL. The Claude API can load them from any site even with web tools off, and a URL can carry data to the site it names.

You have two controls:

- Check the URLs in messages from untrusted sources before you send those messages to a session.
- Have an organization admin turn off images and PDFs by URL in the Claude Console, in the organization that your server's Developer API key belongs to.

The Console setting applies to every application in that organization, not only to your server, so consider what else runs there.